An invalid email gives an API response something to complain about, while a clean request gives it nothing. A Python schema for Claude's structured outputs (replies shaped by a JSON schema in the request) handles both cases with a field that holds either a list of error objects or `None`, and that defaults to `None`. Each object in the list carries a `code` string and a `detail` string, as defined by the Pydantic class `APIError`.

```python
from pydantic import BaseModel


class Payload(BaseModel):
    message: str


class APIError(BaseModel):
    code: str
    detail: str


class APIResponse(BaseModel):
    status: str
    data: Payload
    errors: list[APIError] | None = None
```